A film post-production studio connects Claude to its render queue, its sound library and its edit logs over three separate early-access links. One automation key, used only by the sound team, was left in a vendor's shared folder. The developer plans to clean up the sound link alone.

That scope is too narrow. The links are research preview MCP tunnels in Claude Enterprise, each showing a **Beta token**, and the key is a Tunnels API key. An Owner first revokes each active key on the **Tunnels** page with **Manage keys** under **Tunnels API**. Then the Beta token of each tunnel is treated as exposed: since it has no **Revoke**, an Owner rotates it and contacts the Anthropic account team. Rotation disconnects the tunnel clients using that token, on all three tunnels.

Any tunnel marked "This is a beta tunnel" follows the beta tunnel steps, and each tunnel is checked afterward.